# How to Prepare and Document Payroll Accruals

These steps follow the journal-entry-prep skill in Anthropic's Finance & Accounting plugin (GitHub repository anthropics/knowledge-work-plugins). A payroll accrual records compensation and related costs for the period.

1. **Accrue salary.** Where pay periods are not aligned with month-end, calculate the amount from the working days in the period versus the pay period. Debit salary expense by department and credit accrued payroll.
2. **Accrue bonuses.** Let the amount reflect the plan terms, meaning target amounts, performance metrics and payout timing. Debit bonus expense by department and credit accrued bonus.
3. **Add employer-side costs.** Include taxes and benefits such as FICA, FUTA, health and 401k match. Benefits expense is debited against a credit to accrued benefits, and payroll tax expense is debited against a credit to accrued payroll taxes.
4. **Consider paid time off.** Track the PTO/vacation accrual liability if policy or jurisdiction requires it.
5. **Attach the support.** The skill expects seven items on every journal entry:
   - a clear, specific description or memo of what the entry records and why
   - calculation support showing how amounts were derived (formula, schedule, source data reference)
   - a reference to source documents, such as the payroll register, PO numbers, invoice numbers or contract references
   - the accounting period the entry applies to
   - who prepared the entry and when
   - evidence of review and approval per the authorization matrix
   - a reversal indicator stating whether the entry auto-reverses and the reversal date
6. **Obtain professional review.** The skill states that it helps with journal entry workflows and gives no financial advice. Qualified financial professionals should review all entries before they are posted.